# Post-incident review: an Argo CD sync replaced a running MCP tunnel stack

*This is a fictional review of a Claude Enterprise MCP tunnel deployment on Kubernetes with Argo CD 3.1 or later.*

**What happened.** An engineer needed a second install of the tunnel stack. To save time, they edited the existing Argo CD Application and synced it. Argo CD replaced the stack that was already running.

**Cause.** Reusing the Application of a running tunnel stack replaces that stack. A new install needs its own Application, which carries the install's name and has the namespace of that name as its destination.

**Other problems found in the change**

1. *`targetRevision` held a chart version.* With a version in that field, Argo CD deploys whichever chart the registry serves. The field must hold the verified digest:

   ```yaml
   source:
     repoURL: oci://us-docker.pkg.dev/anthropic-public-registry/charts/tunnel
     path: .
     targetRevision: <chart-digest>
   ```

   The chart values go under `helm.valuesObject` in the same `source` block.

2. *The copied values contained `setup.skip: true`.* When values with that setting are reused, it must be `false` for the new Application's first sync.

3. *The setup token's Secret was added to the manifests.* A setup token is the Owner-created credential that lets the stack's setup component add its certificate authority (CA) to the tunnel through the tunnel certificate API, which is in beta. The setup component runs before Argo CD applies the manifests, so this Secret has to stay out of them and is created with `kubectl` instead.

**Actions.** The team's template now creates one Application per install and pins the digest. It also carries a note for installs that use the **Your own CA** option: leave the `tunnel-ca` Secret out of the manifests as well, so that a prune can't remove it.